The `claude_args` input in Claude Code Action's external contributor review workflow, an example in the solutions guide `docs/solutions.md`, passes an `--allowedTools` list with three entries. They are the inline comment tool `mcp__github_inline_comment__create_inline_comment` and two Bash patterns, one for `gh pr comment` and one for `gh pr view`. As written, the workflow doesn't run Claude on pull requests from forks.

```yaml
claude_args: |
  --allowedTools "mcp__github_inline_comment__create_inline_comment,Bash(gh pr comment:*),Bash(gh pr view:*)"
```